"They gave us ten days. Do we actually have to answer by then, or can we let it pass?" The founder of a small coffee roaster puts this to his in-house lawyer after a rival's counsel sends a letter telling him to drop a product name.

The cease-desist skill in Anthropic's claude-for-legal ip-legal plugin takes a position on this when it triages an incoming cease-and-desist letter with `/ip-legal:cease-desist --receive`. According to the skill, the sender's stated deadline should be noted, but it does not legally bind the recipient unless a specific statute gives it teeth. The skill does not treat that as permission to let the date slide without thought: "Ignoring a stated deadline entirely is a choice, not a default." It also notes that filing usually follows silence, not the deadline date.